**Q: Our stack isn't Python. My read is that the claude-quickstarts `agents` code is small and meant to be ported, not shipped as is. Fair?**

Yes, that reading matches how the project describes itself. The core logic of the `agents` reference implementation in anthropics/claude-quickstarts is under 300 lines of code. Its README says the implementation is not prescriptive and that it deliberately lacks production features, so the missing production pieces are a design choice. The README also invites developers to translate the patterns to their own language and production stack, and it adds that Claude Code can help with that translation. A team working in another language is therefore using the project in a way its README encourages.